**The follow-up question after an open mandate**

"Whatever moves it" is an acceptable reply when a developer is asked what may change in a Claude app during eval iteration. One more question should still follow: is there anything to leave alone? The answer is almost always yes. It might be a required tone, a tool the app is contractually bound to keep, or a compliance disclaimer in the prompt. The `/claude-api hillclimb` workflow gathers such items as the off-limits list.